On a laptop, the school timetable agent runs fine. Deployed behind the district's request proxy, the same `claude-sonnet-5-6` call comes back as a 400 `invalid_request_error`, and the developer spends an hour looking for a typo in the `display` value.

The spelling is correct. The request sets thinking `display: "updates"` to receive progress updates, the notes that Claude writes between tool calls, and that value is in beta. It is accepted only together with the beta `thinking-display-updates-2026-08-18`. Here the proxy was dropping the beta header.

A missing beta is easy to mistake for a misspelling, since `"updates"` without the beta produces the very error that an unknown `display` value produces. When this 400 appears, the developer should check both the value and whether the beta reaches Claude Platform. Letting the header through the proxy fixes the deployment.